**Q: I assumed every Claude Code subagent needs a `tools` field or it gets rejected with that zero-tools error. So I have to list something, right?**

No. Leaving the `tools` field out of a subagent definition never causes "Agent would be spawned with zero tools". A subagent with no such field gets every tool available to subagents. The refusal is for a list whose entries all fail to match a usable tool.

Two other setups also avoid the refusal, with a very different result. If `tools` is present but empty, or if `disallowedTools` removes every entry in it, Claude Code launches the subagent without any tools. An omitted field and an empty list are therefore not interchangeable, even though neither one produces the error.